**Q: My little chat script streams output with `client.completions.create(..., stream=True)`. I'd love to keep the text showing up bit by bit after upgrading to `anthropic` 1.x for Python. What do I switch to?**

Use `client.messages.stream(...)` and read the text from its `text_stream`. That pair replaces a `stream=True` Text Completions call, which can't stay because 1.x has removed `client.completions.create()`.

The arguments need the same conversion as a non-streaming port to the Messages API. Your `HUMAN_PROMPT`/`AI_PROMPT` string becomes a list such as `messages=[{"role": "user", "content": "Why is the sky blue?"}]`, and `max_tokens_to_sample=` becomes `max_tokens=`. After that, point the loop that printed completion output at `text_stream`.